**Our token refresh response got lost on the way back. Is that customer's refresh token burned?**

Not necessarily. In Linked billing, part of the Claude Platform OAuth beta, each refresh at `auth.claude.com` replaces the customer refresh token that you sent. A short recovery window exists for lost answers. When the replaced token arrives again for the first time within 30 seconds of its replacement, you receive a new access token and refresh token, and the pair that never reached you is revoked. Store the new pair and use only that.

One exception applies: a token that was under 30 seconds old when it was replaced gets `invalid_grant` instead. A read timeout is also handled differently, because that refresh might still be running and shouldn't be repeated.